**Q: Which legal-clinic commands handle new-case intake and letters to clients?**

Two commands in the legal-clinic plugin of Anthropic's claude-for-legal repository cover those jobs. `/legal-clinic:client-intake` is for a new case: it takes a student through an intake specific to the practice area, including red-flag spotting and conflict checks. `/legal-clinic:client-letter` drafts a letter to the client in plain language, written at a 6th-grade reading level. An appointment confirmation and a status update are typical examples. The letter is a draft rather than a finished product, since the student edits it and the supervising professor approves it.